An idle session in Claude Managed Agents (beta) is not always waiting on you, because sessions go idle for various reasons. To tell whether yours needs an answer, fetch its latest `session.status_idle` event and look for the value `requires_action` in `stop_reason.type`. If that value is present, the next step is yours, and the pending events are identified in `stop_reason.event_ids`.